**Textbook passage: the model as an argument**

In Apple's Foundation Models framework, a `LanguageModelSession` is handed the model it will talk to. Claude for Foundation Models, a beta Swift package, uses that design to offer Claude as one more value for the `model:` argument. The app holds the decision: a session given Claude uses Claude, and a session given Apple's on-device model uses that model.

Making the Claude value available takes three steps. The package is declared under `dependencies` in `Package.swift` as `.package(url: "https://github.com/anthropics/ClaudeForFoundationModels.git", from: "0.1.0")`, or added in Xcode by entering the repository URL under File > Add Package Dependencies…. The target then lists `ClaudeForFoundationModels` as a dependency. Finally, the Swift file imports both the framework and the package.

The listing shows the value being created and passed on:

```swift
import FoundationModels
import ClaudeForFoundationModels

let model = ClaudeLanguageModel(
  name: .sonnet5,
  auth: .apiKey(ProcessInfo.processInfo.environment["ANTHROPIC_API_KEY"] ?? "")
)

let session = LanguageModelSession(model: model)
let response = try await session.respond(to: "Plan a 4-day trip to Buenos Aires.")
print(response.content)
```

Everything specific to Claude sits in the second import and the `ClaudeLanguageModel` initializer. There, `name` selects the model and `auth` supplies a credential, in this case a development key read from `ANTHROPIC_API_KEY`. The initializer accepts three further parameters that the listing leaves out: `timeout`, `serverTools` and `baseURL`, the last of which defaults to `https://api.anthropic.com`.

The final three lines are ordinary framework code, written as they would be for any Foundation Models provider. Directing this request to the on-device model would mean changing what is passed as `model:`.